Staff at a bicycle manufacturer work in Claude Enterprise, and the in-house developer, who holds the Owner role, has been searching the Claude Console for somewhere to plug in the company's AWS KMS key.

For Claude Enterprise, customer-managed encryption keys (CMEK) are configured in claude.ai. Open **Data and privacy** under **Organization settings** (https://claude.ai/admin-settings/data-privacy-controls) and find **Encryption keys**. Then:

1. Click **Add key**, enter a **Display name** and select **AWS KMS**.
2. Tick the checkbox confirming you have read the CMEK documentation and click **Continue**.
3. Check that the key policy contains the **Organization ID for the key policy**.
4. Paste the ARN into **KMS key ARN** and click **Add**.

Adding can't be undone, applies organization-wide and turns off or changes some features for every user. If the key is deleted, Anthropic can't recover the data it protects.